Anthropic-managed storage is storage that Anthropic runs. Workspaces use it when they are on the **Anthropic managed** card in the Claude Console. For the Claude models that require 30-day data retention, that card is the default. A workspace on Anthropic-managed storage isn't on Enterprise Frontier Safeguards (EFS, in beta), because Anthropic stores encrypted copies of its prompts and responses.